**How many custom agents a Claude Code team tends to keep**

A handful of well-scoped agents is where most teams end up, Anthropic reports in its guide to Claude Code subagents. The reason is reliability. Claude chooses on its own which specialist should receive a task, and that choice becomes less dependable when the list of candidates grows large. The guide lists this pitfall, among its cases against using subagents, as "too many specialist agents."